Two people at a small agency hit the same wall in one week: a copywriter on a MacBook and a developer on Windows both fail to sign in with a password to a remote machine from Claude Desktop. Each sees "Claude's SSH sign-in helper isn't working on this computer".

The helper shows the OpenSSH client's prompts, and the reason for its failure is under **View details**, on the `What failed:` line. For both, that line says `it is missing`, yet the remedy differs by platform. On macOS or Linux, reinstall Claude Desktop, which covers the copywriter. On Windows, update the app instead. The developer must not uninstall or reset the MSIX package, even if the card says to reinstall, because doing so can delete data kept in the package.